After a run, the report-builder skill in Anthropic's Small Business plugin has Claude state in one line that the report ran and the definition is saved. Claude then offers the single most relevant next step, with at most two others, for a maximum of three offers. An offer the owner declined earlier in the session is never repeated. The skill names three follow-ups: `/report-pack`, which wraps the report in context on a cadence; `business-pulse`, which gives the business picture around the numbers; and `cash-flow-snapshot`, used when the report raised a cash question.